**What to share before asking Claude for a program workbook**

"If we do X → then Y happens → leading to Z impact" is a compact way to tell Claude how a program is meant to work. Claude needs this reasoning to build a program design toolkit, the Excel workbook that holds a program's planning documents. Existing documentation about goals, immediate outcomes, outputs and inputs can supply it. The other option is to give Claude information on the program's Theory of Change model, which is the name for this chain from action to impact.